**Running the proxy without root**

A home folder closed to other accounts, a single-member primary group of the same name, and no path to root through `sudo` or group membership describe the user that Claude Code's self-hosted Agent Proxy, in public beta, runs under. That user is named `agent-proxy`. For Debian or Ubuntu, the first command below, typed from the administrator's login, creates it with its own group and no login shell:

```bash
sudo useradd --system --user-group --create-home --home-dir /var/lib/agent-proxy --shell /usr/sbin/nologin agent-proxy
```

The second sets the required mode 700 on its home:

```bash
sudo chmod 700 /var/lib/agent-proxy
```